Where an instruction for Claude Code should live depends on who needs it. Guidance that every engineer on the project should share goes in the Project-scope CLAUDE.md file. Personal notes that should stay out of git belong in the Local-scope CLAUDE.md. A preference you want applied in all of your projects goes in the User-scope CLAUDE.md. Claude Code allows multiple CLAUDE.md files, its automatically included context files, so these three scopes can be used side by side.